# A conversation between two engineers about calling Claude from Azure

Priya, new to the team, asked Tomas how their Azure services authenticate to the Claude API.

**Priya:** What credential does the service send to Claude?

**Tomas:** A short-lived Anthropic access token beginning with `sk-ant-oat01-`. We get it through Workload Identity Federation, or WIF. Microsoft Entra ID signs a JSON Web Token, a JWT, for the workload, and the workload hands that JWT to Anthropic at `POST /v1/oauth/token` in return for the access token.

**Priya:** Where does the Entra JWT come from?

**Tomas:** That depends on the host. VMs, VM Scale Sets, App Service, Functions and Container Apps take the managed identity path: the code asks the platform's local token endpoint for a JWT belonging to the identity assigned to the resource. On Azure Kubernetes Service, AKS, the workload uses Entra Workload Identity.

**Priya:** Then Anthropic sees two kinds of token?

**Tomas:** It sees the same shape either way. The issuer is specific to our Entra tenant, and the managed identity's object ID fills both the `sub` and `oid` claims. Obtaining the token is the only part that varies between the paths.

**Priya:** I am adding a new service next week. Do I create an app registration for it?

**Tomas:** No. The tenant has a single app registration, with a service principal, that stands for the Claude API audience, and every workload in the tenant requests tokens for it. We created it first, because Entra refuses to issue a token for an audience that does not exist in the tenant. You will need an identity on your resource and a federation rule on the Anthropic side that matches your token's claims.